**How long can a Claude Message Batch run?**

*My Ruby script creates a Claude API Message Batch and keeps the returned object in a variable while it waits. I figured it's a few minutes at most. Good enough?*

Plan for much longer: a Message Batch, which is a group of message requests submitted together, can take up to 24 hours to process. If your script exits during that time, the variable is gone. Store the `batch.id` that `client.messages.batches.create` returns as soon as you have it.

```ruby
batch = client.messages.batches.create(requests: requests)
File.write("batch_id.txt", batch.id)
```

Here `requests` is your array of `custom_id` and `params` hashes. A later process can pass the saved ID to the Ruby SDK's `client.messages.batches.retrieve` to check status and to `results_streaming` to read the output.